**Am I right that the tool-scope lint in claude-for-legal covers the cookbook documentation too, and not only the tool grants?**

Yes, according to the CLAUDE.md of Anthropic's `claude-for-legal` repository. It says `scripts/lint-tool-scope.py` enforces that a managed-agent cookbook's README security table and the comments in `agent.yaml` match what the YAML actually grants. The file puts it this way: "Don't claim a tool a subagent doesn't have."

In practice, if you remove a tool from a file under `subagents/`, update the security table in that cookbook's `README.md` and any `agent.yaml` comment that mentions the tool. This is one of two cookbook rules that the script is said to enforce; the other restricts the orchestrator to local-only tools.